When a user returns to an earlier conversation, the interface has to show past turns of the Claude Managed Agents (beta) session before any new ones. Opening the SSE stream won't supply them, as it carries only live events from the time of connection onward. The past turns have to come from the session's full history, which is read page by page through the paginated list endpoint `GET /v1/sessions/{id}/events`.